Agent Skills extend Claude's capabilities on the Claude Platform. A Skill is an organized folder of instructions, scripts, and resources, and Claude loads it dynamically to perform a specialized task. The feature launched on October 16, 2025 as the `skills-2025-10-02` beta. Skills have a prerequisite: the code execution tool must be enabled.